**How do I set up somewhere to store a user's credentials with Claude Managed Agents in Ruby?**

Create a vault. In Claude Managed Agents, a vault is the container that holds credentials for MCP servers, and the Ruby SDK exposes it under the beta namespace as `client.beta.vaults`:

```ruby
require "anthropic"

client = Anthropic::Client.new

vault = client.beta.vaults.create(
  display_name: "Alice",
  metadata: {external_user_id: "usr_abc123"}
)
puts vault.id # "vlt_01ABC..."
```

The `display_name` labels the vault, and `metadata` can carry a key of your own, such as `external_user_id`, to tie it to a user record in your application. The returned ID begins with `vlt_`. Keep it, because you need that ID both to add credentials and to attach the vault to a session.